`Invalid access token, does not contain scopes` is a Zoom error with two possible causes, according to the Team Chat OAuth setup example in the partner-built Zoom plugin for Claude. One is that scopes are missing on the app. The other is that the scopes were changed and the user did not re-consent afterwards. The same example lists `chat_message:write` and `chat_channel:read` as the typical scopes for the Zoom Team Chat API.